**Q: Watching a session, I saw new tool calls show up while a confirmation prompt was still open. Bug?**

That is expected behavior for async tools in Claude Managed Agents (beta), where the agent calls its tools from scripts. An approval holds one call. While that call waits for your confirmation, the only code that has to wait is code that needs its result.

Everything else is free to continue: other calls in the same script, the agent's other scripts, and the agent itself. Continuing isn't guaranteed to be immediate, because the server can delay a call. So you may see plenty of activity or very little, and an open prompt shouldn't be counted on to keep unrelated calls from running.